**Checklist, please: what must a Claude Messages API call include to get thinking titles?**

Three items, all on the same request:

1. Streaming. Titles, the short status lines that describe what Claude is working on, are delivered while it thinks.
2. `thinking.display` set to `"titles"`, for example `{"type": "adaptive", "display": "titles"}`.
3. The beta header `thinking-display-titles-2026-12-01`.

The feature is in beta, so the header belongs on each request that asks for titles, including later turns of a conversation. Leaving the header out produces a 400 error, and a request that doesn't stream has `"titles"` treated as `"omitted"`. The model must be Claude 4 or later, running adaptive thinking or extended thinking.